**The tool function is only step one**

A tool function, the Python function that Claude can call for data or actions, is just the first step of tool use with Claude on Google Cloud's Vertex AI. Two more steps follow. The developer creates a JSON schema that describes the function to Claude, and then integrates it into the chat system. The function itself, such as `get_current_datetime`, is straightforward Python, and the complexity lies in properly connecting it to Claude's tool-calling system.